# Code review: a cost-code report built on local sessions

A teammate in a Claude Enterprise organization eligible for tags submitted this plan for a job that uses the Compliance API. Local sessions are those running on users' machines.

```text
1. Read the Activity Feed to detect changed cost codes
2. GET /v1/compliance/apps/sessions/local/{session_id}/messages
3. If user.email_address is null, label the owner "deleted account"
4. Save next_page; continue from it in next week's run
```

**Step 1 finds nothing.** Tag changes on local sessions never reach the Activity Feed. Poll the local session list with overlapping `updated_at.gte` windows. Expect a delay too: `tags` reflects what accompanied the session's latest retained Claude API call, so an edited cost code becomes visible once the session makes its next call.

**Step 2 may be more than the report needs.** Users can tag local Claude Code or Cowork sessions outside claude.ai projects, and all three local session endpoints return the `tags` object, for example `{"cost_code": "CC-4410"}`, in the format used for a chat's tags. The list response already supplies the cost code without a transcript.

**Step 3 mislabels everyone.** The messages endpoint does no email resolution and returns `null` for `user.email_address` on every session. Match `user.id` with the list endpoint or with `GET /v1/compliance/apps/sessions/local/{session_id}` to obtain the address.

**Step 4 fails with 400.** Cursors expire 24 hours after the first page of the pagination run that issued them. The job must then start over without `page`, and it will see the retention boundary as it stands at that time. Store each cursor with its session ID and `order`, because using it with a different session or order also returns 400.